All paid plans gained in-line visuals in Claude Cowork, according to an Anthropic update dated April 22, 2026. In chat the coverage was wider from the start: the March 12, 2026 announcement listed every plan type. The feature in both cases is Claude's ability to create interactive charts, diagrams and visualizations inside its responses.